**The regex behind a Claude tool's `name`**

`name` labels a user-defined tool in the Claude API's `tools` parameter and must satisfy this pattern:

```text
^[a-zA-Z0-9_-]{1,128}$
```

That allows 1 to 128 characters drawn from letters, digits, underscores and hyphens. Beyond validity, there is a convention for tools spanning several services or resources: put the service first, as in `github_list_prs` or `slack_send_message`. The prefix makes tool selection unambiguous as the library grows, and it is especially important when tool search is in use.